**Invalid tool calls in the Claude Messages API**

An invalid tool call is a `tool_use` block that your code can't accept, for example one whose `input` is missing a required parameter. Respond with a `tool_result` that states the error and sets `"is_error": true`. Claude can then try the call again with corrections. In this example, the error text is written by the developer:

```json
{
  "role": "user",
  "content": [
    {
      "type": "tool_result",
      "tool_use_id": "toolu_01A09q90qw90lq917835lq9",
      "content": "Missing required parameter: location",
      "is_error": true
    }
  ]
}
```